A pub-quiz generator asks Claude to verify each trivia answer online, with `web_search` and `web_fetch` as its only tools. The developer wrote a handler that waits to be asked for search results, and it has never fired.

It is not needed. When a Claude API turn calls only server tools, meaning tools whose code Anthropic runs, a server-side loop performs each operation and feeds the output to the model before the response reaches the application. One request may trigger several searches, and the quiz app normally just reads the final answer.

The exception is a loop that stops before completing, most often because it pauses. The loop has an iteration limit, and reaching it returns `stop_reason: "pause_turn"` instead of `"end_turn"`. The work is then unfinished, so the app re-sends the conversation, including the paused response, to let the model continue.